**Our agent ran a couple of server tools, then Claude refused partway through. A teammate says that resending the original request to a fallback model with the credit token is always safe. True?**

No. With fallback credit (beta on the Claude API), a token from a refusal that followed server tool runs can require the retry to continue the response. A plain resend is then rejected with a 400 error in `strict` mode. In `best_effort` mode it is served, so the server tools execute again and are billed again.

The outcome reason for this case is `continuation_only`: server tools ran, and the retry didn't continue. Add the refused response's `content` to the retry within 5 minutes of the refusal. Amazon Bedrock and Claude Models on Google Cloud (Google managed) differ, because tokens there redeem only with the unchanged request.